Kwame administers build servers at a logistics company on the Claude Enterprise plan. He has spare hosts ready to run the team's Claude Code cloud work inside the company network, yet nobody in the organization has switched the capability on, and he assumed it came enabled.

Claude Code self-hosted environments, which execute cloud sessions on infrastructure the organization operates, are off by default. They are in public beta for Team and Enterprise organizations. To enable them:

1. Cloud sessions, the Claude Code sessions that run somewhere other than a developer's machine, must already be enabled for the organization.
2. An Owner opens the **Cloud environments** admin page at claude.ai/admin-settings/cloud-environments.
3. The Owner turns on **Allow self-hosted environments**.

If Kwame does not hold the Owner role, he asks someone who does. While that setting is on, Claude Code refuses to start ultrareview.